**Our account rep is the only route for Verification Portal linking issues, right? I'd like a second option.**

No, there is a second route. For trouble with a linked cloud account (an AWS account, Google Cloud project, or Azure subscription linked in the Verification Portal), you can contact Anthropic support as an alternative to your Anthropic account team. Support is reached through https://support.claude.com/en/articles/9015913-how-to-get-support.

Whichever one you contact, give your organization's name, the account's ID, and the exact message shown. A few specific messages point to the account team in particular. For example, if the portal verifies an Azure subscription and then says "This subscription couldn't be linked", contact your account team and give them the subscription ID.